Sofia has to convince her manager at a fitness-app company that their Claude integration should be hosted centrally and not installed on each customer's computer. She needs concrete reasons.

The `build-mcp-server` skill in Anthropic's mcp-server-dev plugin gives four for its default, a remote streamable-HTTP server, which is a hosted service speaking the Model Context Protocol (MCP) over streamable HTTP. First, there is zero install friction, since users add a URL and are done. Second, one deployment serves all users, and the developer controls upgrades. Third, OAuth flows work properly, because the server can handle redirects, the DCR auth flow and token storage. Fourth, it works across Claude desktop, Claude Code, Claude.ai and third-party MCP hosts. The skill says to choose this model unless the server must touch the user's local machine, a condition Sofia's cloud-based product doesn't have.